**Keeping the starting model fixed across model releases**

Anthropic's default model updates as models are released and retired, so a Claude Enterprise organization that follows it will see its starting model move. To keep new conversations beginning on one chosen model through those releases, until someone deliberately changes it, the organization sets its own. Doing so takes an Owner, a Primary Owner, or a custom role carrying the Identity & Access permission. The setting they change is called the organization default.